To point the code-modernization plugin for Claude Code at code stored outside the workspace, a link is made at `legacy/$system`, where `$system` is the system's name. Windows uses a junction, `cmd /c mklink /J legacy\$system <absolute path>`, and otherwise a symlink is made with `mkdir -p legacy && ln -s <absolute path> legacy/$system`. Claude does this when `modernize-preflight` receives `--source <path>`, with safeguards. The directory must exist, the filesystem root and the user's home directory are ruled out, and the link is created only when `legacy/$system` is absent. An existing one that points somewhere else is reported and left alone.